Sam, new to a hospitality startup, uses the team's database helper in Claude Code and wonders what happens if it ever tries to change a booking record. Would the change go through, or fail silently?

With the `db-reader` subagent example, a `PreToolUse` hook runs a validation script before each Bash command. When a command contains one of the script's SQL write keywords (INSERT, UPDATE, DELETE, DROP, CREATE, ALTER, TRUNCATE, REPLACE or MERGE, in any letter case), Claude Code blocks the command and the subagent sees this message:

```text
Blocked: Write operations not allowed. Use SELECT queries only.
```

The script writes that text to stderr and exits with code 2. The system prompt already tells the subagent to refuse writes, so the block is a backstop. Writes containing none of the keywords pass the hook, which is why the connection should use a read-only database user.